**Q: Claude makes interactive diagrams on my laptop but I see nothing on my iPhone. Do I need a higher plan?**

Your plan is not the cause. Custom visuals, the diagrams, charts and interactive elements that Claude builds inline in its replies, are in beta and open to all Claude users. The limit is the platform: they work on Claude web and in the desktop apps, in both chat and Cowork, and they don't render on Claude for iOS or Claude for Android. To see and use custom visuals, work in Claude on the web or in the desktop app rather than in the mobile apps.